An oral historian's technical assistant has a drive of recorded interviews and wants the steps, in order, for getting searchable text out of them with Zoom's tools.

The `scribe` skill in the Zoom plugin for Claude gives a five-step core workflow for Zoom AI Services Scribe:

1. Get Build-platform credentials and generate an HS256 JWT, a JSON Web Token signed with the HS256 algorithm.
2. Choose a mode: fast mode for one short file, or batch mode for stored archives and large sets.
3. Submit the transcription request.
4. For batch jobs, poll job or file status, or receive webhook notifications.
5. Persist and post-process the transcript JSON.

Step 4 applies only to batch jobs, which are asynchronous. A drive of interviews is a stored archive, so the assistant would choose batch mode, track progress, and then save and process the JSON that comes back.